Invoicing through Anthropic sales determines what happens after a Claude Console organization uses up the monthly API credits included with its linked Claude Max, Ultra, or Team plan. For an organization invoiced this way, usage beyond the included credits is billed as usual. The credits cover usage up to their amount, and the organization's ordinary billing handles the rest.